Splitting a write is the fix for 400 `ip_allowlist_too_many_changes` on the Claude Admin API's IP allowlist endpoints (beta). Each range added or removed is one change, and a request can carry 450. Read the list, pick up to 450 changes toward your target, and send the full list with those changes applied. Add new ranges before removing the ones they replace. Continue from each response until the list matches the target. Include your own address every time, because each saved list takes effect.